**`trigger_context` on a deployment run**

`trigger_context` describes what triggered a Managed Agents deployment run (beta, Claude API), along with trigger-specific metadata. It takes one of two shapes. With `type: "schedule"`, the deployment's cron schedule fired the run, and a `scheduled_at` timestamp accompanies it. With `type: "manual"`, the run was started by creating a session directly against the deployment.

```json
"trigger_context": {
  "scheduled_at": "2019-12-27T18:11:19.117Z",
  "type": "schedule"
}
```